At a food distributor, Leticia handles the electronic documents exchanged with grocery chains. One afternoon she wants to check those exchanges, retrieve a stored file, and halt a file that a coworker started uploading by mistake.

The Celigo connector in the Claude marketplace has tools named for each of these jobs. For EDI, electronic data interchange, it has two: list_edi_profiles and list_edi_transactions. For storage it also has two: get_storage_file_download_url, named for obtaining a file's download link, and cancel_storage_upload, named for stopping an upload. Leticia's first need points to list_edi_transactions, her second to get_storage_file_download_url, and her third to cancel_storage_upload. All four belong to the Celigo connector for Claude, which she adds through its "Add to Claude" link.